The matter-close skill of the litigation-legal plugin, in Anthropic's claude-for-legal repository, covers the case of a non-lawyer who has not reviewed a closure with an attorney. It tells Claude to generate a one-page brief to bring to one, covering the matter, resolution type and terms, final versus initial exposure, reserve accuracy, related matters or appeals still live, what could go wrong with premature closure, and what to ask. It also points to the professional regulator's referral service in the user's jurisdiction, such as the state bar in the US or the SRA/Bar Standards Board in England & Wales.